Running a lunchtime study group for fellow engineering lecturers, Anil wants to split an AI course across two meetings and needs a natural break point so that nobody stops in the middle of a topic.

Claude Academy's "AI Fluency for educators" divides evenly, with two parts of 2 lessons each. The first part, "Introduction and AI Fluency Framework," gives a summary of Delegation, Description, Discernment, and Diligence, the four elements of the 4D framework, applied to student contexts. The second part, "AI Fluency applications for educators," applies the 4D framework to course design and learning materials. Anil can assign the 2 lessons of the introductory part for the first meeting and save the 2 lessons on applications for the second, when the group turns to its own courses and materials.